A mechanical engineer at a small machine shop keeps her part designs on a Windows PC and regularly has to turn them from one 3D file type into another. She would like to ask her AI agent to do it, with the files staying where they are on her machine.

3D CAD Converter, a plugin listed in the Claude marketplace, fits this case. It lets an AI agent use 3D CAD Converter on a Windows PC, and it converts STEP, IGES, STL, OBJ, FBX, glTF, 3MF and other 3D/CAD files. According to its listing, it "Runs locally on your files," so the conversion happens on her own computer.

To get it, she opens the 3D CAD Converter page in the marketplace at https://claude.com/marketplace/plugins/3d-cad-converter and selects "Add to Claude."